After a merger of two engineering groups, Daniel writes a migration script that adds a long list of codebases for Claude to reach from Slack, all in one update. The call fails, and he wants to know whether the trouble is the size of his request or the total that would result.

It can be either. In the beta Claude Tag organization API, a Bundle is the object that grants access to repositories. The error code `repository_limit_exceeded`, returned with HTTP status 400, means that the update adds an entry and that the request or the Bundle would hold more than the limit. Its `details` object is `BetaRepositoryLimitExceededErrorDetails`, which carries one field:

```
error_code: "repository_limit_exceeded"
```

Since that object has no other field, Daniel checks both counts himself: the entries in the request, and the entries the Bundle would end up holding.